**Which permission mode does a Claude Code tool_decision event report?**

*Q: I'm new to Claude Code telemetry. One event's `permission_mode` doesn't match the mode my session was in, and I never see a value for Manual mode. What's going on?*

The `permission_mode` attribute on the `claude_code.tool_decision` OpenTelemetry event, available from Claude Code v2.1.301, holds the mode in effect at the moment that call's permission check started. Its possible values are `"default"`, `"plan"`, `"acceptEdits"`, `"bypassPermissions"`, `"dontAsk"` and `"auto"`.

Manual mode has no value of its own and is reported as `"default"`. As for the mismatch, check whether a subagent made the call: in that case the event shows the subagent's permission mode, not the session's.